**Q: I assumed AI slide tools rebuild the entire presentation every time you ask for a change. My manager has notes on only two slides. Will Claude in PowerPoint redo all thirty?**

No. Claude for PowerPoint (the add-in available on Pro, Max, Team, and Enterprise plans) makes pinpoint edits to specific slides without regenerating the whole deck. Select the slide, say what should change, such as "Simplify the text on this slide," and Claude makes that edit. It is also built for rounds of revision: you can work through your manager's feedback with Claude for PowerPoint while it preserves the formatting and keeps the slides compliant with your template.